**I've just found the Economic Index connector in claude.ai and I'm not sure where to start. What sort of thing should I even ask it?**

Anthropic gives two sample questions for its Anthropic Economic Index connector. One is broad: which occupations use AI the most. The other zooms in on a single profession: what kinds of tasks teachers use Claude for. Both draw on the index, which measures how AI is actually being used in the economy. The connector is meant for questions about AI use across occupations, tasks, and places, so either example makes a reasonable first prompt, phrased as you would ask it in everyday conversation with Claude.